**Ramp in the two modes of tax-season-organizer**

Ramp plays a part in both modes of tax-season-organizer, a skill in Anthropic's Small Business plugin. In quarterly mode, card spend by category feeds the expense side of the tax estimate. Anything not yet synced to the ledger is spend the profit and loss statement (P&L) does not know about, so the skill tells Claude to name it as an adjustment rather than fold it in silently. In year-end mode, Ramp's vendor and bill records help confirm a payee list built from the ledger; Ramp is a cross-check there, not the source of truth.